An engineering manager, Dele, maintains a shared set of instructions that walks new hires through the codebase in Claude Code. He wants to state in the file itself which Claude model handles that job, instead of mentioning it in a chat message to each new hire.

His instructions are an Agent Skill, and the `model` field covers this. It goes in the frontmatter, the YAML block at the top of SKILL.md, and specifies which Claude model to use for the skill:

```yaml
---
name: new-hire-tour
description: Explains the codebase to new developers. Use when someone asks how the system works.
model: sonnet
---
```

The field is optional, since only `name` and `description` are required. It is also one of the fields that Claude Code adds on top of the core fields defined by the agent skills open standard.